The daily brief of the `/brief` skill, in the legal plugin of Anthropic's anthropics/knowledge-work-plugins repository, includes a pass through chat when chat is connected. Claude is told to look for overnight messages in legal team channels, direct messages requesting legal input, and escalations or urgent requests. It also watches for mentions of legal-relevant topics, and the skill names five of them: contract, compliance, privacy, NDA (non-disclosure agreement) and terms.